While reading the log of a three-agent demo, a computer science student named Jonas suspects a bug. The lead summarized both teammates correctly, but it never once stopped to check its mail.

That log matches the sample run of the fixed three-agent team in the Claude Cookbook recipe "Async multi-agent orchestration" (Anthropic Python SDK, model `claude-opus-4-8`). Every agent has two custom tools: `send_message` reaches other agents, and `wait_for_message` blocks until one writes. The run's summary read:

```
helper1: 1×send_message, 1×wait_for_message
helper2: 1×send_message, 1×wait_for_message
lead: 2×send_message
```

The lead never called `wait_for_message`, because the helpers' introductions were appended automatically to the result of its own `send_message` call. After each round of tool calls, the agent loop empties the agent's inbox on the shared hub and attaches the messages to the last tool result:

```python
inbox = hub.drain(name)
if results:
    results[-1]["content"] += hub.render(inbox)
```